The discernment-nudge skill lives at `skills/discernment-nudge/SKILL.md` in Anthropic's anthropics/skills GitHub repository. It tells Claude to invoke it before finalizing a substantive answer or draft that the user may act on, such as advice, a plan, an estimate or a data analysis. If the skill applies, Claude appends 2-3 short follow-up questions. Each question is tied to something specific in what Claude just produced and helps the user check key facts, probe the reasoning or assumptions, or notice missing context. The skill allows this at most once per conversation.